**Waiting for a thread versus being cut from the list**

A subtask can be held back in two ways in Anthropic's orchestration mode example (Claude API, Python SDK, `claude-opus-5-6`). If all `ThreadPoolExecutor` workers are busy, it waits and runs later; the worker count is `MAX_CONCURRENT`, 10 in Python and unused by the sequential PHP port. If it sits past the allowed length of one Workflow call's list, it is not run, and this text is placed ahead of the results:

```python
f"(note: {dropped} subtasks beyond MAX_TOTAL_SUBTASKS={MAX_TOTAL_SUBTASKS} were not "
"run; rerun them in a follow-up Workflow call)\n\n" + joined
```

That per-call length is `MAX_TOTAL_SUBTASKS`. Every subagent conversation adds token cost.